**`the module failed without a message` in Claude Code mods**

This text means that a Claude Code mod's `Client` failed with an error carrying no message, such as `throw new Error()`. A line appears in the `Client`'s place, naming the mod and the module file:

```text
my-mod: Client client/spinner.js: the module failed without a message
```

Locate the throw in the `Client`'s code and add a message to the error, and the line will display it. Before v2.1.289, the reason shown was `Error`.